Starting new automations sooner, and building them on assets already under the bank's governance, is the benefit that Anthropic's case study ties to faster process reviews at MVB Bank. The reported change is a cut from 40 hours to 2 hours for a process improvement review. MVB Bank achieved that reduction with Claude, according to the same case study.